The GOOD STANDING block ends the report generated by the entity-compliance skill in the corporate-legal plugin (`anthropics/claude-for-legal`). It gives the date good standing was last confirmed, the number of entities with confirmed good standing out of the total, and the names of entities that have gone unconfirmed over the last 12 months:

```
GOOD STANDING:
  Last confirmed: [date]
  Entities with confirmed good standing: [N] of [total]
  Entities not confirmed in last 12 months: [list]
```